**When the project conversation stops delivering replies**

A banner reading "Claude's replies aren't getting through" can appear in the conversation of a Claude Code project, a public beta feature for Pro, Max, Ultra, Team, and Enterprise plans. Reconnecting costs you only the reply Claude was composing at that moment, and the project's task threads aren't touched. To reconnect, click **Restart Claude** on the banner itself. Alternatively, open **Project settings > Advanced**, find the row labeled **Restart Claude**, and click **Restart**.